Thirty prototype tasks were started at once, and all were finished by the time the person who launched them returned. That account comes from Notion Product Manager Eric Liu, describing Notion's setup on Claude Managed Agents. By his explanation in Anthropic's case study, Claude is very good at coding, where Notion's own agent is not the best even though it uses Notion well, and Claude also excels at the "long tail of artifacts," the files that lie beyond Notion pages.